`commonroom_create_segment` is the tool that Common Room's roi-attribution skill names for creating the segment that holds attributed accounts. The skill, part of a partner-built plugin in Anthropic's knowledge-work-plugins repository, specifies the call this way:

```
commonroom_create_segment (entityType organization, no filter)
```

Claude names the segment after three things from the attribution: the definition agreed with the customer (stages, opportunity types, amount, match rule, timing), the slice of rep actions examined (such as one rep or one segment), and the window of time covered.